# Ask a platform engineer: my Claude study helper goes beyond the course notes

*I teach evening geology classes and built a study helper on the Claude API. I want its answers to come strictly from my course notes. How do I set that up, and how do I test it? — Rock Collector*

Dear Rock Collector,

The technique you want is called external knowledge restriction: you instruct Claude explicitly to use only the provided documents and not its general knowledge.

For layout, borrow from Anthropic's example prompts for reducing hallucinations (output that is false or inconsistent with the context). Some open with a role, such as "As our M&A advisor" or "As our Data Protection Officer". They place the material in tags through a variable, as in `<documents>{{DOCUMENTS}}</documents>`, and put grounding or verification instructions after it, with everything in the user message. Your version:

```text
As our geology tutor, answer the student's question.
<documents>
{{DOCUMENTS}}
</documents>

Question: {{QUESTION}}

Use only information from the documents above. Do not use
your general knowledge.
```

Two advanced techniques help with testing, and both take more than one request. In Best-of-N verification, you run one prompt multiple times and compare the results; if the answers about basalt differ between runs, the mismatch could indicate a hallucination. In iterative refinement, you feed an answer into a follow-up prompt and ask Claude to verify or expand on its previous statements, which can catch and correct inconsistencies.

Expect a significant reduction in hallucinations and not their disappearance, and always validate critical material, such as an exam answer key, yourself.